**`List.of(...)` with wrapped GitHub resources**

`List.of(...)` from `java.util.List` gathers the repositories meant for one Claude Managed Agents session (beta). Every element is a `BetaManagedAgentsGitHubRepositoryResourceParams` wrapped by `SessionCreateParams.Resource.ofGitHubRepository(...)`, and each states its URL, mount path and GitHub token. This Java snippet prepares a frontend and a backend repository:

```java
import java.util.List;

var resources = List.of(
    SessionCreateParams.Resource.ofGitHubRepository(BetaManagedAgentsGitHubRepositoryResourceParams.builder()
        .url("https://github.com/org/frontend")
        .mountPath("/workspace/frontend")
        .authorizationToken("ghp_your_github_token")
        .build()),
    SessionCreateParams.Resource.ofGitHubRepository(BetaManagedAgentsGitHubRepositoryResourceParams.builder()
        .url("https://github.com/org/backend")
        .mountPath("/workspace/backend")
        .authorizationToken("ghp_your_github_token")
        .build()));
```